**Q: I gave `compile_single_rule` one sentence and got two rules back. Bug?**

That's expected. In the Claude Cookbook guide "Content policy enforcement with Claude", the Python function `compile_single_rule` turns a plain-English policy sentence into JSON rules, and one sentence can legitimately need several. The guide's synthetic example says that sign-up bonus offers greater than $1000 must be flagged for review and are blocked outright in New Jersey. It compiled to `custom_signup_bonus_over_1000_review`, with action `flag` scoped to states other than NJ, and `custom_signup_bonus_over_1000_nj_block`, with action `block` scoped to NJ. Both test the model-judged field `signup_bonus_over_1000`. The compiler's prompt tells Claude not to collapse or drop any part of the sentence.